`status.reason` appears only in a closed Safety Case file, meaning one whose `status.type` is `closed` rather than `open`. Safety Cases are Anthropic's requests to investigate messages in Enterprise Frontier Safeguards (beta). The field is `null` if Anthropic gave no reason. Otherwise it's an object whose `type` is one of these, and Anthropic can add values:

- `responded`: Anthropic has your response.
- `window_ended`: no valid response within 7 calendar days of `created_at`.
- `ended_by_anthropic`: Anthropic ended the case before the 7 calendar days ended.